The model tier defaults of the math-olympiad skill, detailed in `references/model_tier_defaults.md`, set the workflow by model tier. Haiku uses 8 solvers and 3 verify passes, abstains after 2 revise fails and skips presentation. Sonnet uses 4 solvers and 5 verify passes, abstains after 3 revise fails and does the presentation pass. Opus uses 3 solvers and 5 verify passes plus a full pattern sweep, abstains after 4 revise fails, and makes 2 presentation drafts, picking the cleaner one.